**An unfamiliar Slack entry in a config file**

While tidying her home directory, Elena, an engineering manager, opens `~/.claude.json` and finds `claude.ai Slack` under a key named `disabledMcpServers`. She doesn't remember typing it.

Claude Code wrote it. `disabledMcpServers` is its per-project opt-out list for Model Context Protocol (MCP) servers, and Claude Code doesn't connect to a server listed there. The list covers:

- user-configured servers
- plugin servers
- servers an organization provides through managed settings
- the claude.ai connectors that Claude Code fetches itself
- built-in servers that default to on

When someone disables a claude.ai connector with the per-project toggle in the `/mcp` panel, Claude Code records it in this list under its display name. That accounts for Elena's entry: it is what switching off the Slack connector in a project leaves behind.